**Validating user-entered tool names in a TypeScript Agent SDK app**

When users type tool names into your app, for a permission rule, a hook matcher, or the `tools` or `disallowedTools` option, you can compare their input with names the Claude Agent SDK exports in exactly that spelling. The exports arrived as alpha features that need v0.3.301 or newer, and they are available from both the main package `@anthropic-ai/claude-agent-sdk` and its `/core` path. Current built-in names are in `BUILTIN_TOOL_NAMES`, and earlier accepted names are in `LEGACY_TOOL_NAME_ALIASES`.

```typescript
import {
  BUILTIN_TOOL_NAMES,
  LEGACY_TOOL_NAME_ALIASES,
} from "@anthropic-ai/claude-agent-sdk/core";
```